**`CLAUDE_CODE_ENABLE_GATEWAY_MODEL_DISCOVERY`**

`CLAUDE_CODE_ENABLE_GATEWAY_MODEL_DISCOVERY=1` turns on gateway model discovery in Claude Code, in which the `/model` picker lists models from a gateway's `/v1/models` endpoint. Claude Code 2.1.129 (May 6, 2026) made discovery opt-in through this variable. In versions 2.1.126 through 2.1.128 it had happened automatically.

```bash
export CLAUDE_CODE_ENABLE_GATEWAY_MODEL_DISCOVERY=1
```